**My habit is to type something vague like "fix the login thing," see what comes back, and add details over five or six messages. Does that cost me anything with Claude Opus 4.8?**

It tends to. When Claude Opus 4.8 receives an ambiguous or underspecified prompt and the missing details arrive gradually over multiple user turns, token efficiency tends to be lower, and sometimes performance is too. The comparison is with the same task described well at the start. Part of the token cost comes from the model reasoning more after user turns in interactive coding sessions.

Gather those five or six messages into one. Say what is failing in the login flow, what outcome you want, and which constraints apply, all in the first human turn.